A film festival's subtitle pipeline lets a fast model translate dialogue while a stronger model weighs in on tricky idioms. The developer wrapped every request in a handler that requeues the whole reel if the stronger model is unreachable, yet the handler never fires.

That matches how Claude's advisor tool works. The tool (beta header `advisor-tool-2026-03-01`, type `advisor_20260301`) lets an executor model such as `claude-sonnet-5` consult an advisor model such as `claude-opus-5-6` mid-generation. When that consultation fails, the Messages API request still succeeds. The failure is placed inside the `advisor_tool_result` block, the executor receives it, and it keeps translating without further advice.

So the reel comes back finished, possibly without the stronger model's input. If unadvised subtitles deserve a second look, the pipeline should check the response content for an `advisor_tool_result` whose `content.type` is `advisor_tool_result_error`, because no request-level exception marks it.